**I assumed the Claude Tag Activity page would list each task and the person who requested it. It doesn't. Am I missing a filter?**

No filter is missing. The Activity page for Claude Tag (Claude working in your Slack channels) does not keep a log of every task and its requester. That record is spread over several places, including the Slack thread where the request was made, the work itself (posts, commits, pull requests), and the audit log of each connected system Claude Tag acted in.

Your Claude organization's audit log won't fill the gap either, because it tracks admin changes and not tasks. To reconstruct who asked for something, start with the Slack thread, then check the output and the connected tool's own log.